**`allowed_domains` on `web_fetch` compared with `web_search`**

`allowed_domains` (Java and PHP `allowedDomains`, C# and Go `AllowedDomains`) appears on both web tools in Claude Managed Agents (beta), with a distinct purpose on each.

- On `web_fetch` it is a security control, since any URL the agent fetches can carry data to the site it points to. List only the sites the agent needs.
- On `web_search` it selects the sites whose results, including their page text, reach the agent. The query still goes to the search provider.